One broken preview can cost the owner's trust in a whole set of designs. If three real Canva designs appear beside a single "Show Image" gray rectangle, the owner doubts the three good ones as well, although nothing is wrong with them. That is the reason given for not showing a carousel while one of its designs has failed to render. The warning against partial carousels appears in the gotchas file of the social-content-engine skill, in Anthropic's small-business plugin.